**How to monitor an advisor cap in production**

When the beta advisor tool (`advisor_20260301`) has a cap, the stronger advisor model that your executor consults may occasionally reach it. The Claude Messages API reports this in three places.

**Step 1: set the cap.** Put `max_tokens` on the tool definition. It limits thinking plus text for each advisor call independently. The truncation signals in steps 2 and 3 exist only when it is set.

```python
tools = [{"type": "advisor_20260301", "name": "advisor",
          "model": "claude-opus-5-6", "max_tokens": 2048}]
```

**Step 2: read `stop_reason`.** A call that hits the cap returns `stop_reason: "max_tokens"` inside the `content` of its `advisor_tool_result` block. The field is present on both result variants, the plaintext `advisor_result` and the encrypted `advisor_redacted_result`, whichever advisor model you use. This Python helper takes one block as a dictionary:

```python
def advice_was_cut(block):
    return (
        block["type"] == "advisor_tool_result"
        and block["content"].get("stop_reason") == "max_tokens"
    )
```

When it returns true, decide whether to raise the cap or to let the executor continue on partial guidance.

**Step 3: know what the executor sees.** The API appends a notice naming your cap to the advice text, for example `[Advisor output truncated at max_tokens=2048.]`. The executor gets it in its own context. Your client can read it as well when the advisor returns a plaintext `advisor_result`. Because that visibility is tied to the plaintext variant, `stop_reason` is the check that works in both cases.

**Step 4: track headroom.** Find the matching `advisor_message` entry in `usage.iterations` and compare its `output_tokens` with your cap. This shows calls that came close without being truncated.